Scoping a Claude Managed Agents domain filter to part of a site, such as `example.com/blog`, is possible for searching but not for fetching. Only `web_search` takes a path after the hostname. The path must avoid `?`, `#`, spaces and the characters `$ , | ^ !`. Because the provider treats such an entry as a URL pattern, prefer a bare hostname where one will do. For `web_fetch`, the `allowed_domains` and `blocked_domains` values must stop at the host:

```json
{
  "type": "web_fetch",
  "name": "web_fetch",
  "enabled": true,
  "allowed_domains": ["example.com"]
}
```